Approve Connector Request is an endpoint of the Claude Admin API, part of the beta Connectors API for Claude Enterprise organizations. A Connector Request gathers the requests that members have made for one connector listed in the connector directory, and this endpoint approves it. Approval does two things: it enables the connector for the organization and approves every member who is waiting on it.

```http
POST /v1/organizations/connector_requests/{directory_connector_id}/approve
```